One machine at a podcast hosting company serves the agent tools for episode metadata and also runs an admin dashboard and a metrics service on other ports. Several teammates can create agents, and the operator wants them to reach only the tools.

Self-hosted Claude Managed Agents handles this through the allowlist entry. Model Context Protocol (MCP) servers give agents tools for other systems, and their hosts are listed under `mcp.allowed_hostnames` in the settings file. When an entry has no port, anyone who can save an agent can point it at any port on that host. For a host that runs other services, the entry should include the port:

```yaml
mcp:
  allowed_hostnames:
    - mcp.example.com:443
```

The operator replaces the bare hostname with this form and applies the change.